A city librarian has finished a short Instagram video announcing a weekend book sale. When he watches it on his phone with the volume off, he realizes that the date is only spoken aloud and that the words on screen are tiny. He wants the whole thing checked before he posts it.

The skill for this is `reels-accessible-audio-text`, one of 12 instruction-only skills in Instagram Reels Skills - Automations.app, a plugin in the Claude marketplace. It reviews five parts of a Reel: captions, overlays, narration, sound mix and rights. The purpose of the review is that the Reel remains understandable under two conditions, on small screens and with sound muted.

Both of the librarian's problems fall within it. The spoken date is a matter of narration and captions, and the tiny words are a matter of overlays.